A platform engineer inherits the Claude setup from a colleague who left no notes. An event planner asks him whether she can share a page that Cowork saved on her laptop. His own monitoring dashboard shows no Cowork data, and he cannot tell whether an export was ever set up.

One request to the Compliance API, `GET /v1/compliance/organizations/{organization_id}/settings`, addresses both.

The planner's page is a Live Artifact, which is a page that Cowork saves on a member's computer. `cowork_live_artifacts_enabled`, the admin setting "Live Artifacts in Cowork", reports whether members can use and share them. Limits from her role are not reflected in the value.

For the empty dashboard he reads `cowork_otlp_export_configured`. This Boolean reports whether an OpenTelemetry endpoint is set for Cowork monitoring. False tells him that no endpoint is set, which would account for the missing data.